**Our library's metadata advertises support for Python 3.9 and up. If we start depending on `anthropic` 1.x, can we leave that line alone?**

You'll have to raise it. Version 1.x of the Anthropic Python SDK requires Python 3.10 or newer, so a project that depends on it can't keep 3.9 as its lowest supported interpreter.

The 3.9 floor tends to be written in more than one place. Search for `requires-python`, `python_requires`, `python-version`, `py39` and `3.9` across your manifests, CI config, `tox.ini`, `noxfile.py`, `.python-version` and `Dockerfile`. For example:

```bash
rg -n -F "py39"
```

Each hit that sets or tests a 3.9 minimum needs to move to 3.10 or later as part of the upgrade from 0.x.